Twelve volunteers at a food bank have Claude Console logins for the pantry-scheduling tool they maintain. With the organization's own encryption key now in place, the developer in charge asks whether their names and photos moved under it, and whether anything stopped working if they didn't.

Under customer-managed encryption keys (CMEK) on Claude Platform, account data for users in the organization stays encrypted with Anthropic's key. That includes names, email addresses, and profile pictures. Preserved records are in the same category: Anthropic can preserve specific records in three narrow cases, and those use Anthropic's key too.

Nothing is disabled on this account. Features that store data under Anthropic's key stay available, and some of them, though not all, can be turned off in **Settings**.